A URL that ends in `:rawPredict` or `:streamRawPredict` and has `.../publishers/anthropic/models/{model}` in its path is calling Claude on Google Cloud's Agent Platform. Its host is `aiplatform.googleapis.com`, `aiplatform.us.rep.googleapis.com`, `aiplatform.eu.rep.googleapis.com` or `{region}-aiplatform.googleapis.com`. These values identify the offering as Claude Models on Google Cloud (Google managed), the one that Google operates.